**Q: Do the rules about promptable offerings cover the Claude usage of our own staff, or is this only about reselling? And does ZDR fall under the same rules?**

The requirements for promptable and non-promptable offerings apply when you offer Enterprise Frontier Safeguards (EFS) to your own customers, who are called end customers. That customer-facing arrangement is their stated scope. Most of the requirements depend on whether a given offering is classified as promptable, so settle that classification early.

Zero data retention (ZDR) has a different entry point. For ZDR, begin by checking which of your end customers are eligible, instead of beginning with the promptable and non-promptable requirements.